**Q: Handsontable Skills plugin: just one skill, for the grid?**

No, it has two. The Handsontable Skills plugin in the Claude marketplace includes one skill named `handsontable` and another named `hyperformula`. The `handsontable` skill is the one for the grid: it is meant for questions about Handsontable DataGrid, a JavaScript data grid with spreadsheet-like UX. The `hyperformula` skill is meant for work with HyperFormula (HF), a headless, open-source TypeScript spreadsheet calculation engine. Both appear under "What's included" on the plugin's marketplace listing.